**Inline policy for AWS sign-in to Claude Platform on AWS**

The inline policy for AWS sign-in goes in an IAM Identity Center permission set and lets Claude Desktop on 3P users call a Claude Platform on AWS workspace. It allows `aws-external-anthropic:CreateInference` and `aws-external-anthropic:CountTokens` on the workspace ARN, `sts:TagGetWebIdentityToken` on `*`, and `sts:GetWebIdentityToken` on `*` under two conditions. Replace the example ARN with your own.

```json
{
  "Version": "2012-10-17",
  "Statement": [
    {
      "Effect": "Allow",
      "Action": [
        "aws-external-anthropic:CreateInference",
        "aws-external-anthropic:CountTokens"
      ],
      "Resource": "arn:aws:aws-external-anthropic:us-west-2:123456789012:workspace/wrkspc_01AbCdEf23GhIj"
    },
    {
      "Effect": "Allow",
      "Action": "sts:TagGetWebIdentityToken",
      "Resource": "*"
    },
    {
      "Effect": "Allow",
      "Action": "sts:GetWebIdentityToken",
      "Resource": "*",
      "Condition": {
        "ForAnyValue:StringEquals": {
          "sts:IdentityTokenAudience": [
            "https://api.anthropic.com",
            "https://platform.claude.com"
          ]
        },
        "StringEquals": {
          "aws:CalledViaLast": "aws-external-anthropic.amazonaws.com"
        }
      }
    }
  ]
}
```